A homework tutor app stores chat history in a database, and its save step drops any content block whose text is empty. After moving to Claude Sonnet 5.5, the developer sees follow-up requests fail on conversations loaded from storage.

Claude Sonnet 5.5 is a model with preserved thinking on the Claude API, so each assistant turn has to be sent back exactly as received: the whole `content` array, in its original order. That includes thinking blocks whose text is empty. Such a block is complete, because its `signature` field holds the reasoning in encrypted form.

The developer should remove the empty-text filter and check the rest of the path too, since serializers, filters, and stream parsers can all break an exact round trip. One exception needs separate handling: an assistant turn that holds a `fallback` block follows its own rule.